# Briefing: Sections 10.10 to 10.13 in Step 4 of the clinical-trial-protocol skill

**Subject.** The clinical-trial-protocol skill in Anthropic's life-sciences repository generates clinical trial protocols for medical devices or drugs. Its Step 4 file, `04-protocol-operations.md`, covers operations and statistics, and it gives Claude a line target for each part of protocol Section 10.

**Four consecutive parts.** Claude is told to write 10.10 Protocol Deviations in about 30 lines and 10.11 Publication and Data Sharing Policy in 40 lines. Section 10.12 Conflict of Interest Policy is set at 30 lines. Section 10.13 Additional Considerations is the only one of the four with a range, 20-40 lines.

**Starting definition.** Section 10.10 opens by saying what counts as a protocol deviation: "Any departure from protocol procedures, inclusion/exclusion criteria, or good clinical practice".

**Public results.** Section 10.11 includes posting on ClinicalTrials.gov. Per 42 CFR Part 11, if applicable to the trial, results are posted within 1 year of the primary completion date. Four kinds of content are named: participant flow, baseline characteristics, the primary and secondary outcome measures, and adverse events.

**Remaining operational matters.** Section 10.13 holds study-specific operational details not covered elsewhere in the protocol, such as special laboratory procedures, biospecimen handling, imaging core lab procedures or centralized assessments. It also states any special equipment, facilities or certifications that the study requires, and the skill's sample wording is "Sites must have capability for 24-hour monitoring for first infusion". Emergency procedures appear if applicable. They consist of 24/7 contact information for the study team, emergency unblinding procedures, and the management of medical emergencies related to the intervention.